**Cutting token cost and response time on Claude Opus 5**

To spend fewer tokens and get faster responses from Claude Opus 5, the primary control is the effort parameter, which governs how much the model thinks. Moving from the default of `high` to `medium` or `low` gives strong quality with a fraction of the tokens and latency. Your own evals, run from `high` as the starting point, show where quality holds. Demanding coding and agentic work calls for the opposite move, up to `xhigh`.